Data handling for turning off thinking on Claude Platform applies to `/v1/messages` with `thinking`. The feature is eligible for zero data retention, with restrictions applying to Covered Models, and it is HIPAA eligible. There is one exception nearby: thinking titles aren't HIPAA eligible. If a HIPAA-enabled organization sends the `thinking-display-titles-2026-12-01` beta header, its request returns a 400 error.